Changing an agent's model can invalidate its advisor in Claude Managed Agents (beta), where an invalid pairing returns a 400 at save time. This matters when the new model is Claude Fable 5.2 or Claude Mythos 5.2, because an agent on either one accepts just two advisor IDs. The default advisor choice, `claude-opus-5-6`, is not among them. As part of the move, the `model` field of the `advisor` member needs to become `claude-fable-5-2` or `claude-mythos-5-2`.